**So Claude was basically a nice-to-have for the 2025 Audience Strategies report, right? They'd have finished it anyway?**

Founder David Boyle said otherwise. "The 2025 project wouldn't have been completed without Claude, given our late start and compressed timeline," he stated in Anthropic's case study, referring to the annual "State of Electronic Music" report that Audience Strategies produces. Boyle also described a change in what the team can do after publication: "We're now much more effective advocates for the report and its findings." He said the team has the capacity to engage with policymakers, speak at industry events, and work directly with stakeholders to implement recommendations.